# Briefing: Reading Zoom's Numeric Error Codes

**Where the codes are listed.** The Zoom plugin, a partner-built plugin in Anthropic's knowledge-work-plugins GitHub repository, keeps a file named `common-errors.md` among the troubleshooting material of its rest-api skill. That file pairs Zoom REST API error codes and HTTP status codes with causes and solutions. A Zoom error code is the number in the `code` field of a failed call's response body, and it is separate from the HTTP status.

**Some numbers have two meanings.** In the plugin's table, code `300` appears with HTTP 400 for an invalid request caused by bad JSON or a validation error, and again with HTTP 404 for a meeting that was not found. Code `200` appears with HTTP 401 for invalid credentials and with HTTP 429 for an exceeded rate limit. For these two numbers, the HTTP status tells the meanings apart.

**Three further entries.**

| Code | HTTP | Message | Cause | Solution |
|---|---|---|---|---|
| `124` | 400 | Invalid parameter | Wrong parameter type or value | Validate parameters against the API docs |
| `1001` | 404 | User does not exist | Invalid userId or wrong `me` usage | Check the userId and review `me` keyword rules |
| `3000` | 404 | Cannot access webinar info | Webinar does not exist, or no access | Check the webinarId and scopes |

**How codes relate to statuses.** The file attributes `404 Not Found` in general to an invalid userId or meetingId or to misuse of `me`, the keyword a User OAuth app should use in place of a userId. Codes `300`, `1001` and `3000` narrow a 404 to a meeting, a user or a webinar. For `429 Too Many Requests`, caused by too many requests per second or per day, the file calls for exponential backoff and throttling.